Which organization does a given Claude API call belong to? The answer can be read from the response itself. Suppose a logging layer records each call and should tag every entry with the organization behind the API key that made it. Starting on February 10, 2025, every API response carried that organization ID in a header, and the name to look for is `anthropic-organization-id`.